Couples who use a wedding planning assistant keep adding pictures over a long conversation: bouquets, cakes, table settings, then more bouquets. To keep requests manageable, the developer has been deleting older pictures from the history.

On the Claude API, a better fit is to upload each picture to the Files API and cite it by `file_id`, the identifier that an upload returns. Every request in a multi-turn or agentic exchange resends the whole history, so base64 images are carried in full each time. A `file_id` reference keeps the payload small no matter how many images have accumulated. A history entry in Python looks like this:

```python
{"type": "image", "source": {"type": "file", "file_id": file_upload.id}}
```

Here `file_upload` is the object returned by `client.files.upload`. Amazon Bedrock and Claude Models on Google Cloud (Google managed) take only base64 sources, so this approach is unavailable there.